Who should a developer contact when their organization doesn't yet have self-hosted Claude Managed Agents? It's worth checking first whether they're a member of a Claude Console organization that has been given access, because then signing in and switching to that organization is the step to take. Otherwise access has to be requested, and the people who handle that request are the Anthropic account team.